Four typical gaps can open between an AI deployment and a company's AI policy: an unapproved vendor where an approved list exists (procurement must act), required disclosure to affected parties that nobody has built a mechanism for, a human-review requirement that the deployment lacks (redesign is needed), and a use case in a category where AI is banned outright (work stops). These are listed as common drift in aia-generation, Anthropic's impact assessment skill within the claude-for-legal repository's ai-governance-legal plugin.